On Monday a colleague attaches a second identity to the Azure Functions app that writes tasting notes for a coffee roaster, and the app's request for a token begins failing at once. The code, which later trades that token for Claude access, has not changed.

The token request never said which managed identity it meant. With Workload Identity Federation for the Claude API through Microsoft Entra ID, a resource that has more than one user-assigned identity selects one by adding this to the request:

```
client_id=<IDENTITY_CLIENT_ID>
```

Azure recommends always including it. Without it, the outcome depends on the resource. The roaster's app has no system-assigned identity, so the request fails outright as soon as a second user-assigned identity is attached. A resource with a system-assigned identity enabled fails more quietly: it silently receives that identity's token, which then fails the `oid` match in the Anthropic federation rule.